**Q: I saw `context: fork` in a colleague's Claude Code skill. What does it do?**

It runs the skill in its own subagent context. The line is a field in the YAML frontmatter at the top of `SKILL.md`, and like every frontmatter field it is optional. A deployment skill might use it like this:

```yaml
---
name: deploy
description: Deploy the application to production
context: fork
disable-model-invocation: true
---
```

The last two fields do separate jobs. `context: fork` decides where the skill runs, while `disable-model-invocation: true` keeps Claude from triggering it automatically. One exception applies: Claude Code ignores the `context` field in skills provided by MCP servers.